An engineer at a furniture manufacturer is building a small report on how Claude is configured in the factory-floor Slack channel. He has two problems. He knows only the IDs that Slack assigned, and the channel's stored settings don't show what it inherits.

The Anthropic Terraform provider's Claude Tag data sources for a single channel or workspace, `anthropic_beta_claude_tag_slack_channel` and `anthropic_beta_claude_tag_slack_workspace`, have an argument for each problem.

`find_one_by` finds the Claude Tag ID from Slack's own IDs. That ID starts with `slch_` for a channel and `slws_` for a workspace.

The second argument changes which values come back:

```hcl
include_inherited = true
```

With it, the data source reads the settings that apply after inheritance instead of the stored ones, which is what the report should show. The Claude Tag API is in beta and available only to Claude Enterprise organizations.